**Listing and reading MCP resources in the Python Agent SDK**

An MCP server can provide resources, each identified by a URI. Two built-in tools in the Python Agent SDK work with them: one lists what is available, and the other reads a single item.

The listing tool is named `ListMcpResourcesTool`. Its only input is `server`, typed `str | None`. The field is optional, and a server name there filters the resources to that server. The result has an unusual shape, because it is a list rather than a dict, so `tool_use_result` holds a `list` for this tool. Each resource gets one entry:

```python
[
    {
        "uri": str,
        "name": str,
        "mimeType": str | None,
        "description": str | None,
        "server": str,
    }
]
```

`mimeType` and `description` are optional, and `server` names the server that provides the resource.

The reading tool is named `ReadMcpResourceTool`. It takes two strings: `server`, the MCP server name, and `uri`, the resource URI to read. A listing entry carries both values under those same keys.

Reading returns a dict with a `contents` list. Every item has a `uri` and may have a `mimeType`. The `text` field (`str | None`) holds the text content, or, for binary content, a note about it. When Claude Code saved binary content to disk, `blobSavedTo` is present and gives the path of the saved file. Failure is reported outside the list: a top-level `error` field is present when the server couldn't read the resource.